**Q: I assumed the point of scaffolds for below-level students was to take the struggle out of a history lesson. Is that how Anthropic's `k12-lesson-differentiation` skill treats them?**

A: No. Rule R4 of the skill's social studies reference, which covers below-level scaffolds, says "The goal is to preserve productive struggle, not eliminate it". Scaffolds are supports for thinking, and they must not reveal answers or collapse the historical or civic reasoning that the standard requires. R4 supplies a test for any proposed support: does it leave the disciplinary thinking to the student, or does it perform that thinking for the student? A support that does the thinking on the student's behalf is not a scaffold under this rule.